An auction house's lot-description tool has a function, `canBillConsignor()`, that returns true whenever a status lookup says the customer is linked. The name promises more than the lookup does.

With Claude Platform OAuth (beta), the response to `GET /v1/user_profiles/{id}` includes `connection_status.type`, which describes that user profile's connection to the app whose client ID was sent in `oauth_app_id`. A connection is the record tying the customer's Claude organization to the profile. The field has three values:

- `connected`: a connection to the app is active.
- `disconnected`: the profile was linked, and its connections have ended.
- `not_connected`: the profile has never been linked to the app.

Getting `connected` doesn't guarantee that a request bills the customer. Each request that bills a customer still needs handling for the `403` codes and the two `402` billing errors, whatever the earlier lookup returned.